`Ctrl+X Ctrl+K` is the Claude Code key chord that stops every running background subagent when pressed twice within 3 seconds. It has a second effect on artifacts, the live pages a session publishes to claude.ai: Claude stops replying to comments on every artifact for the rest of the session. Asking Claude to resume replies doesn't undo this stop. Automatic comment replies are a feature of Claude Code v2.1.228 or later.